**The Claude review summary says some things were "found and not posted". Were those serious bugs?**

*I assumed that line meant Claude Code Review was hiding important bugs from me on the re-review.*

That sentence counts a different group. In a Claude Code Review re-review that starts automatically, for instance after a push, the review body sentence ending "found and not posted" counts nits and pre-existing findings. A nit (🟡) is a minor issue worth fixing, and a pre-existing finding (🟣) is a bug that was in the codebase before your pull request. Findings on code unchanged since the last review are counted separately, in a sentence ending "outside the scope of this re-review and not posted". Comment `@claude review` to get a review that reports both kinds.